**Which key goes first in a scheduled swap**

Priya, a platform engineer, has a routine credential rotation on her calendar for the machine that her team's Claude Code sessions send their requests through. Her usual habit is to kill the old credential and then install the new one.

That machine runs Claude Code's self-hosted Agent Proxy, and a planned replacement of its Agent Proxy key goes in the opposite order. Priya puts the new key in place and runs the health check command `claude self-hosted-agent-proxy doctor`. She revokes the old key only after the new one is in place and the `API:` line of the `doctor` output passes.

This order applies to planned replacements only. If the key may have leaked, Priya follows the leaked-key response, which revokes the key first and installs the replacement afterward.